# Extended thinking on Claude Sonnet 5.5

Extended thinking is the Claude API feature that lets the model reason before it answers. It strengthens Claude's work on complex tasks and makes the step-by-step thought process visible. While it is on, Claude writes its internal reasoning into content blocks of type `thinking`, then draws on that reasoning to compose the final response.

## Adaptive thinking

On Claude Sonnet 5.5 (model ID `claude-sonnet-5-5`), the model chooses how much to think for each request. This mode is called adaptive thinking, and a request selects it with `thinking={"type": "adaptive"}`. Leaving the `thinking` parameter out gives the same result, because adaptive is the default for this model.

The amount that Claude Sonnet 5.5 chooses can be zero. When it judges that a prompt needs no thinking, the response contains no thinking block. Easy prompts and lower effort levels make this outcome most likely.

## Effort

Effort is the control for how hard Claude Sonnet 5.5 thinks, and it takes the place of a token budget. It is set with `output_config={"effort": ...}` and has five levels: `"low"`, `"medium"`, `"high"`, `"xhigh"` and `"max"`. A request that names no level runs at `"high"`.

## Display

A separate setting, `display`, sits inside the `thinking` parameter and governs what the caller can read. Its default on Claude Sonnet 5.5 is `"omitted"`, under which thinking blocks arrive with empty text. Each block still carries its signature, and the thinking tokens are still billed, so empty text does not mean that the thinking was free. Setting `"display": "summarized"` returns a summary of the thinking.

The three settings as keyword arguments in the Anthropic Python SDK:

```python
thinking={"type": "adaptive", "display": "summarized"},
output_config={"effort": "high"},
```